**An unlisted MCP server loading after a Claude Code upgrade**

After upgrading to Claude Code 2.1.305, released October 20, 2026, an administrator may see an MCP server load even though the allowlist never named it. This affects stdio servers defined in `managed-mcp.json` whose only use of `${VAR}` is inside `env`: that release stopped applying `allowedMcpServers` filtering to them. The setting that blocks one of these servers is `deniedMcpServers`.